**Where on-demand compaction runs on Google Cloud and Microsoft Foundry**

On-demand compaction is a beta feature of the Claude Messages API. An application sends its conversation with the `compaction` parameter, and Claude answers with a summary instead of a reply. The summary arrives as a single signed `compaction` block that stands in for the summarized messages on later requests.

Three cloud offerings share one model list for this feature: Claude Models on Google Cloud (Anthropic managed), Claude Models on Google Cloud (Google managed), and Microsoft Foundry (hosted on Anthropic). On each of them the feature is in beta through the Messages API for 17 models:

| Family | Supported models |
| --- | --- |
| Claude Fable | Fable 5.2, Fable 5.1, Fable 5 |
| Claude Mythos | Mythos 5.2, Mythos 5.1, Mythos 5 |
| Claude Opus | Opus 5.6, Opus 5.5, Opus 5, Opus 4.8, Opus 4.7, Opus 4.6 |
| Claude Sonnet | Sonnet 5.6, Sonnet 5.5, Sonnet 5, Sonnet 4.6 |
| Claude Haiku | Haiku 5.5 |

Set beside the Claude API, this table lacks exactly one entry. The Claude API supports on-demand compaction on these same 17 models and also on Claude Mythos Preview, which none of the three offerings lists.

Microsoft Foundry needs a closer reading, because it comes in two hosting forms. The table applies to Foundry hosted on Anthropic. Foundry hosted on Azure has a separate, shorter list of seven models, also in beta: Claude Opus 5.5, Opus 5, Opus 4.8, Sonnet 5.6, Sonnet 5.5, Sonnet 5, and Haiku 5.5.